# Shift log: bringing `acme-claude-retention` to `available`

Task: finish customer-owned storage for Enterprise Frontier Safeguards (beta) on Google Cloud Storage. The Terraform file came from the Claude Console. Our External Storage, Anthropic's record of the bucket, is `estrg_01SDCCSbTxrXDpWc1phhtcfK`.

**09:05** Apply stopped because an organization policy refused the encryption key. A policy refusal of the key or the bucket means checking our other policies before applying again. Did that.

**09:40** New refusal, this time on a grant to an Anthropic account. The fix is to allow the accounts and then apply. A refused grant to Cloud Storage would be handled the same way.

**10:10** The plan says a grant "is tainted, so must be replaced." That plan must not be applied, so I declined it. Looked for the grant in Google Cloud and found it missing, which calls for `terraform state rm` with its address and another apply. Had it been present, the command would have been `terraform untaint` with that address.

**10:35** Waited 10 minutes after the apply, then asked Anthropic to verify using the Python SDK. Only the ID is passed, since the request has no body.

```python
client = anthropic.Anthropic()

storage = client.beta.organization.external_storage.activate(
    "estrg_01SDCCSbTxrXDpWc1phhtcfK"
)

print(f"status: {storage.status.type}")
```

**10:36** Got a 400 with `error.details.error_code` equal to `storage_verification_failed`. Read every `message` in `error.details.failed_checks` and followed each. None asked for new External Storage; if one had, the new record would be the one to activate.

**10:55** The fixes included another apply, so the 10-minute wait started over.

**11:06** Resent the request and saw `status: available`, meaning all checks passed. Note for colleagues who use the Console: **Test setup** sends this very request.